**Deciding who needs more room to work**

Aiko leads a market research team. Two analysts use Claude all day and keep running out of allowance, while the rest of the team dips in occasionally and never notices a ceiling. She wants to know what actually separates the two kinds of seat her company holds.

Her company is on a legacy seat-based Claude Enterprise plan, which has Standard and Premium seats. A Standard seat includes core Enterprise features and usage limits. A Premium seat includes everything in Standard, plus higher usage limits.

The heavy users are therefore the candidates for Premium, and occasional users still have the core Enterprise features on Standard. Aiko asks an Admin to reassign the two analysts in Organization settings > Members. Both seat types are legacy and are unavailable for new Enterprise contracts.